**`claude_code_self_hosted_runner_locked_account` and `locked_account`**

The `claude_code_self_hosted_runner_locked_account` metric and the `locked_account` field of the `[runner:health]` log line show which owner holds a Claude Code self-hosted runner. Both give the owner's email only after the runner has been issued a session token carrying an `act.email` claim. A Claude Tag agent's sessions never carry that claim. Without it, the runner emits no `locked_account` series and logs `locked_account=yes`, which says the runner is locked but not to whom. Self-hosted environments are in public beta on Team and Enterprise plans.